Architects using a building-survey app want a "Job files" tab that shows only what belongs to one Claude agent's run on one site, and nothing from other jobs.

In Claude Managed Agents, each run is a session, and the file listing can be scoped to it. With the Anthropic Go SDK, call `client.Beta.Files.ListAutoPaging`, set `ScopeID` to the session's ID, and include the Managed Agents beta constant in `Betas`:

```go
files := client.Beta.Files.ListAutoPaging(ctx, anthropic.BetaFileListParams{
    ScopeID: anthropic.String(session.ID),
    Betas:   []anthropic.AnthropicBeta{anthropic.AnthropicBetaManagedAgents2026_04_01},
})
for files.Next() {
    f := files.Current()
    fmt.Printf("%s %q\n", f.ID, f.Filename)
}
if err := files.Err(); err != nil {
    panic(err)
}
```

The return value is an auto-paginating iterator: `files.Next()` advances it and `files.Current()` gives the file at that position. Check `files.Err()` once the loop ends, so that a failed listing is not shown as a complete tab.